Claude's verification-code finding is a browser-task feature in which Claude locates a two-step verification code in a connected app and fills it in after the user gives an OK. Anthropic's Claude changelog entry of December 18, 2026, titled "Have Claude find verification codes on Team plans," announced that the feature had become generally available on Team plans. As of that date, Pro, Max, and Ultra plans already had it.